Before changing any code, the maintainer of a veterinary clinic's reminder service wants a full list of what will need attention when the project moves from the 0.x `anthropic` Python SDK to 1.x. Reading every file by hand would take days.

A literal text search builds that list. Each change in 1.x leaves a recognizable string in the code, called a signal, and `rg -n -F` finds fixed strings and prints line numbers:

```bash
rg -n -F -e 'import httpx' -e 'from httpx' -e 'with_raw_response' \
  -e 'completions.create' -e 'output_format' -e 'compaction_control' src/
```

Those are a few of the signals, not all of them. Virtualenvs, `.git`, build output and vendored code stay out of the search. The maintainer saves the hits and works through them as a checklist. Running the same searches after the edits verifies the upgrade.